A Claude Enterprise organization that handles protected health information under a Business Associate Agreement with Anthropic may want Claude Code cloud sessions, cloud scheduled tasks, or Remote Control. Two things have to happen in order. First the Primary Owner applies the unified HIPAA configuration, and then an Owner can enable the features. These three features aren't available under the earlier HIPAA configuration for Claude Code (local mode) and Cowork (local mode), so the unified version is the one that lets an Owner turn them on.